**Q: Any official example projects for the Zoom UI Toolkit? I learn faster from running code, and I need something for token generation too.**

Zoom publishes sample repositories under github.com/zoom, which the ui-toolkit skill of the Zoom plugin in Anthropic's knowledge-work-plugins repository lists. Four cover front-end use of the Zoom Video SDK UI Toolkit:

- `videosdk-zoom-ui-toolkit-react-sample` for React, featuring Hooks and TypeScript
- `videosdk-zoom-ui-toolkit-vuejs-sample` for Vue.js, featuring the Composition API
- `videosdk-zoom-ui-toolkit-angular-sample` for Angular, featuring Services and Guards
- `videosdk-zoom-ui-toolkit-javascript-sample` for vanilla JS

For tokens, use the fifth repository, `videosdk-auth-endpoint-sample`, an auth endpoint that handles JWT generation in Node.js.